**Briefing: Redlining in Claude for Word (December 16, 2026)**

On December 16, 2026, Anthropic posted a Claude changelog entry, tagged for the Legal department, about Claude for Word, the add-in that brings Claude into Word. The entry announced that Claude for Word now lists its edits to a counterparty's markup as tracked changes in one place.

Two terms matter here. A counterparty's markup is the set of edits that the other side has made to a shared document. Redlines are edits shown as tracked changes, which stay visible as proposals until someone accepts or rejects them.

The update works as follows. A user can ask Claude for Word to work through a counterparty's markup. When tracked changes mode is in use, every edit that Claude makes is returned as a tracked change. Claude for Word then gathers those changes into a single list. The decision on each edit stays with the user, who reviews the list and accepts or rejects each change.

Anthropic described this as a new editing and redlining experience and said it is available in the Claude for Word add-in on four plans: Pro, Max, Team, and Enterprise. The changelog entry filed the update under the Claude product.